Community Plans is the feature of Maryland Community Compass that holds more than 150 published comprehensive, small-area, and neighborhood plans. Users can search inside any plan, asking for example "what does Baltimore City's comprehensive plan say about affordable housing?", with citation-ready PDF URLs provided. The platform's MCP server, which exposes read-only tools to Claude, includes these for plans:

```
list_community_plans
read_community_plan
search_community_plan_text
```